**Closing public marketplace access on locally configured Claude Desktop on 3P devices**

On a device configured solely by the local configuration file, even one that a script copied there, Claude Desktop on third-party (3P) 20.24353.0 or later can accept a marketplace from any public HTTPS address. For the fetch commands only, it opens the marketplace's host, the public plugin hosts that the marketplace names, and `registry.npmjs.org`. This occurs while `allowedEgressHosts` is unset or contains just entries limited to Web Fetch alone or Code sessions alone. An administrator can give `allowedEgressHosts` an empty list (`[]`), which limits Code sessions as well, or can block user-added marketplaces with `userPluginMarketplacesEnabled` at `false`.